Two fixes exist for a Claude API request rejected with HTTP 400 `block_binding: Extra inputs are not permitted`, and beta availability decides between them. On a platform that lacks the thinking binding controls beta, take the field out and recover from thinking-block signature errors through strip-and-retry, which removes thinking blocks and resends. On a platform that offers the beta, keep `thinking.block_binding` and add the missing beta header, `thinking-binding-controls-2026-08-01`.